A trivia-night app standardizes on Claude's Haiku family, and its host bot drops the oldest rounds once a game runs long, forgetting the running jokes. The developer would rather condense early rounds and replay the last few exactly. Keep-tail compaction does that on the Messages API: older turns are summarized into a block, and recent turns follow it word for word. It is in beta and needs `compact-2026-09-04`.

Only one Haiku model is listed for it, Claude Haiku 5.5 (`claude-haiku-5-5`). That model appears on every platform offering the feature: the Claude API, Amazon Bedrock, Amazon Bedrock (bedrock-runtime), Claude Platform on AWS, Claude Models on Google Cloud (Google managed), and Microsoft Foundry hosted on Anthropic or on Azure. On bedrock-runtime, access is through InvokeModel with the beta in the request body.